**Where the configuration grid comes from**

The configuration grid lists the setups that a Claude API latency sweep will test on an eval. It is read from three current pieces of Claude documentation: Models Overview, Effort Parameter and Thinking. The grid multiplies every current-generation model the account can call by every effort level that model accepts, then by the thinking settings it accepts: on, off, and up-front thinking off. Latency levers other than these three stay at their baseline settings, meaning the current setup, while the sweep runs.